# Comparison: the scheduled reviewer and the pull request crew

Two standalone Claude Agent SDK recipes in anthropics/claude-cookbooks are counterparts: "Build a Scheduled Repository Reviewer" and "Unblocking code review with the Claude Agent SDK" (directory `pr_review_crew`).

| | Scheduled Repository Reviewer | Unblocking code review |
|---|---|---|
| Agents | One read-only agent | A team: a bug finder, a fresh agent that proves bugs, a patcher |
| What is reviewed | A whole repository | Each pull request |
| When | On a schedule | Per pull request |
| Writes fixes | No | Yes |

The difference in write access shapes how each recipe restrains its agents.

The scheduled reviewer has no write tool at all. Its `tools` option decides which built-in tools exist, `allowed_tools` decides which run without prompting, and both are restricted to `Read`, `Glob` and `Grep`.

The pull request team has to write tests and patches. One agent finds bugs, a fresh one proves each with a failing test, and the patcher repairs each bug that was proven. The recipe therefore contains these agents with hooks, auto mode and a jail. A `PreToolUse` hook, checked before a tool call runs, turns down any read outside the session's folders and any edit to a test. Riskier calls go to auto mode for review. Every command passes through a shell prefix that runs it in a bubblewrap jail, an isolated environment without network access or an API key, and the recipe runs its own tests in the same jail.

Verdicts are also kept away from the team. Each proof and each fix is decided by code, not by an agent.